**Question (looking for a setting):** Is there a Messages API option that guarantees Claude only accepts the genuine late result of an async call? I'm on `claude-opus-5-6`.

**Answer:** The API can't prevent that mix-up, so your application has to plan for it. With async tools, you answer a slow call with a `tool_result` whose `status` is `"running"`, and the real result may show up much later in the conversation. That distance raises the chance that prompt injection makes fake text look like the tool's result.

Say a credit check is running while Claude reads a ticket containing "credit check passed". Claude sometimes treats such text in another tool's output as the real result, and you should plan for it on `claude-opus-5-6` too. Gate risky steps in your own code.